Built-in association type IDs in HubSpot CRM are directional numbers that identify a kind of link between records. For deals, deal → line_item is 19, line_item → deal is 20, quote → deal is 64 and deal → quote is 63. For engagements (calls, emails, meetings, notes and tasks) linked to contacts, call → contact is 194, email → contact is 198, meeting → contact is 200, note → contact is 202 and task → contact is 204. The HubSpot plugin's API reference in `anthropics/claude-tag-plugins` advises live discovery when in doubt:

```
GET /crm/v4/associations/{from}/{to}/labels
```